**For a ten-hour codebase migration with Managed Agents on Claude Platform on AWS, do I need to split the work into separate sessions?**

One session can cover it, provided you send it a user event along the way. On Claude Platform on AWS, a Managed Agents session can run autonomously, meaning with no user events, for at most 6 hours. It then needs reauthentication, and sending any user-role event continues the session.

The limit applies to the stretch of running without user events, so a ten-hour unattended job will hit it. Have your orchestration code or a teammate ready to send a user-role event at that point. This cap is one of three Managed Agents differences from the first-party Claude API.